A compliance counsel at a freight company has a list of new requirements pulled from a changed regulation and a folder of company policies. She wants to know which policy each requirement belongs to.

The `policy-diff` skill, part of the regulatory-legal plugin in Anthropic's claude-for-legal repository, handles this in its mapping step. For each requirement, it tells Claude to find the closest policy in the plugin's indexed policy library and sort the match into one of three kinds. A direct hit means the policy explicitly covers the topic. An indirect hit means the policy covers a related topic and the requirement is a new sub-issue. No match means no policy addresses it, so the gap is "policy doesn't exist".

The sorting decides what follows: direct and indirect hits get a detailed comparison against the policy text, while no-match requirements are called out separately.